**Is the search finished? Three tests before closing a Claude cost project**

A team has found a Claude model tier and effort level that clears its eval's quality floor at lower cost. Three tests decide whether the work is done, illustrated by two measured migrations.

*Has every cheaper candidate been tried?* The model × effort walk keeps going while an unprobed cell (tier plus effort level) projects under the incumbent's cost. Both real programs left such a cell unrun. On the ordinary-workload eval, the entry cell passes at low effort, the next tier down passes at low effort with a clean prompt and is the eventual winner, and the walk goes on to test one tier lower, a question the program never asked. On the frontier-hard eval, the missed probe was the mid tier at low effort, projected cheaper than the cells that were run.

*Is the cost basis stated?* An eval harness keeps its own token ledger, which can count cache reads and writes differently from how the Claude API bills them. The frontier-hard winner's reduction against the old-model baseline was 43% by the ledger. It was roughly 40% after both arms were re-priced with exact token counts from the cache breakpoints. Neither comparison is unfair, because winner and baseline are priced alike within each, but the report should name the one it uses.

*Does the conclusion cover variance?* A saving and an average score leave out stability. The honest conclusion for the frontier-hard migration was a firm cost cut, mean quality comparable to baseline within noise, and noisier results than baseline.